Claude Platform on AWS supports compaction with preserved thinking as a Messages API beta on seven models. The capability lets thinking blocks stay valid in turns you keep after the API summarizes older messages. Supported there are Claude Fable 5.2, Claude Fable 5.1, Claude Opus 5.6, Claude Opus 5.5, Claude Sonnet 5.6, Claude Sonnet 5.5, and Claude Haiku 5.5.